The external ID and the source identity together determine whether a refusal by your IAM roles matters. For an Amazon S3 bucket used as customer-owned storage with Enterprise Frontier Safeguards (beta), **Test setup** and Anthropic's daily check send requests where one of those values is missing or wrong. Your roles must refuse them, so such refusals are expected. A refusal isn't expected when the request has your external ID plus a source identity the role accepts; an AWS organization policy might be blocking Anthropic.